**Code review question: one of our Claude Opus 5.6 calls sets the thinking type to `"adaptive"` and another sends no `thinking` at all. Does the second one skip thinking?**

It doesn't. On Claude Opus 5.6, adaptive thinking is on in both cases, whether you omit `thinking` (`Thinking` in C# and Go) or set its type to `"adaptive"`. The setting to compare is `output_config.effort`, which controls how much the model thinks. Its levels are `low`, `medium`, `high`, `xhigh` and `max`, and a request that sets none gets `medium`. This Python call asks for more than the default:

```python
client.messages.create(
    model="claude-opus-5-6",
    max_tokens=16000,
    output_config={"effort": "xhigh"},
    messages=[{"role": "user", "content": "..."}],
)
```

The `max_tokens` value here is low, so revisit it for your workload.